**Reviewing a pull request that takes our MCP tunnel from Helm chart 1.x to 2.0.0. It deletes `api.wif.tunnelId` and adds nothing in its place. Should I block it?**

The change is safe, though incomplete. Chart 2.0.0 moved the tunnel ID (the `tnl_...` value) from `api.wif.tunnelId` to `tunnel.id`. When `tunnel.id` is unset, the chart's setup component reuses the ID already stored in the `mcp-tunnel` Secret on re-run.

Ask the author to make the move explicit anyway, because that keeps `values.yaml` accurate. Before upgrading, the file should contain this, with `api.wif.tunnelId` removed:

```yaml
tunnel:
  id: tnl_...
```

The federation rule's scope in the Console also needs updating from `org:manage_tunnels` to `workspace:manage_tunnels`. MCP tunnels on Claude Platform are in research preview.